**A customer sync that lost its matching field**

Every night, an integration engineer at a fitness startup matches Claude Platform profile records with rows in the company's own customer database, using the customer number stored on each record. After he upgrades Anthropic's `ant` CLI to version 2.17.0, the field he joined on is gone.

The 2.17.0 release (2026-12-07) removed three fields from the beta user profiles resource and named a replacement for each:

| Removed | Use instead |
|---|---|
| `trust_grants` (and its type) | `programs` |
| `external_id` | `external_user_details.reference_id` |
| `external_user_onboarded_at` | `external_user_details.onboarded_at` |

His job matched on `external_id`, so it should now read `reference_id` inside the `external_user_details` object. If it copies the onboarding date, that value is `onboarded_at` in the same object. The change came as the beta resource took on the fields of the generally available one.